**Q: `/copy` in Claude Code isn't putting anything on my clipboard. I use iTerm2, usually inside tmux. Ideas?**

Run `/terminal-setup` in Claude Code. iTerm2 has a setting called "Applications in terminal may access clipboard", and Claude Code 2.1.121 (April 28, 2026) changed `/terminal-setup` to enable that setting so that `/copy` works. The release stated that this includes copying from tmux, which matches your setup.

```text
/terminal-setup
```

If you last ran the command on a version before 2.1.121, it wouldn't have made this change, so run it again on 2.1.121 or later and then retry `/copy`. The command `claude --version` shows your installed version.